A vault that blocks traffic by default can still serve Claude's customer-managed encryption keys (CMEK) on Azure Key Vault. Add Anthropic's outbound IP addresses to `networkAcls.ipRules`, and `networkAcls.defaultAction` may stay at `"Deny"`. Your own `az keyvault key` commands then have to come from a permitted address. The other accepted default action is `"Allow"`. Private endpoints aren't an option in either case, so `publicNetworkAccess` has to read `"Enabled"`.